**Which key and which Python method get me a full month of spend broken down by tag, chats included?**

Set `ANTHROPIC_API_KEY` to an Analytics API key, create the client with `anthropic.Anthropic()`, and call the Usage and Cost Analytics API's cost list method in the Python SDK:

```python
client = anthropic.Anthropic()

rows = client.beta.organization.analytics.cost.list(
    starting_at="2026-12-01T00:00:00Z",
    ending_at="2027-01-01T00:00:00Z",
    group_by=["tags.claude_apps[cost_code]"],
    limit=1000,
)
```

This request returns December 2026's cost for each `cost_code` value across claude.ai projects, chats, and Claude Code and Cowork sessions. Swap in your own tag key for `cost_code`. Reports that include chat and session tags are in beta for eligible Claude Enterprise organizations.